The dcf-model skill in Anthropic's financial-services repository sets a font color convention for discounted cash flow (DCF) models: blue text for all hardcoded inputs, black text for all formulas, and green for sheet links. It treats three practices as wrong, namely making all text black, using only fill colors with no font color changes, and mixing up which cells are blue and which are black. The skill says these leave inputs indistinguishable from formulas, make auditing impossible and violate xlsx skill requirements.